Mateo works in VS Code with the Claude Code extension. He wants file searches to reach a generated config file that git ignores, and he is tired of changing the permission mode by hand at the start of every new conversation.

The extension has a setting for each. The respectGitIgnore configuration controls including .gitignored files in file searches and defaults to true. It appeared in the Claude Code releases 2.0.30 (October 30, 2025) and 2.0.31 (October 31, 2025), and it is the option Mateo changes when he wants different treatment of ignored files. For the second annoyance, Claude Code 2.0.34 (November 5, 2025) added a VS Code extension setting that configures the initial permission mode for new conversations. He picks his preferred mode once there. Both options belong to the VS Code extension, and having both requires 2.0.34 or later.